`CallToolRequestParams` is the `params` object of a `tools/call` request, which a client uses to invoke a server's tool in Model Context Protocol (MCP) version 2026-07-28. Two fields are required: `_meta`, a `RequestMetaObject`, and `name`, a string giving the tool's name. Three are optional: `arguments`, an object whose keys are strings and whose values may be of any type, carrying the arguments for the call; `inputResponses`, an `InputResponses`; and `requestState`, a string.

```ts
interface CallToolRequestParams {
  _meta: RequestMetaObject;
  inputResponses?: InputResponses;
  requestState?: string;
  name: string;
  arguments?: { [key: string]: unknown };
}
```